**What redaction leaves unchanged in forwarded requests**

Redaction in the self-hosted Agent Proxy for Claude Code keeps values out of checks, the request descriptions that the proxy sends to Anthropic. It doesn't alter the request that the proxy then forwards: the destination host gets the real header and query values. This matters when the destination is one of Anthropic's own hosts. In that case, the real values of whatever you redacted still arrive at Anthropic, or at the provider that serves that site.